**Am I right that claude-for-legal's subpoena-triage skill runs the same full analysis on any subpoena, grand jury ones included?**

No. The subpoena-triage skill in the litigation-legal plugin first sorts the document into one of five types: third-party-docs, third-party-depo, party, CID (civil investigative demand) or grand-jury. For four of those types the workflow continues. A grand jury subpoena is the exception: the skill tells Claude to stop and escalate according to the plugin's configuration file, `~/.claude/plugins/config/claude-for-legal/litigation-legal/CLAUDE.md`. The skill treats a grand jury subpoena as criminal and outside its scope, and it instructs Claude to flag the document for immediate escalation to criminal counsel.